After learning that a funder runs applicants' finances through an AI tool, the head of a youth arts nonprofit fears that software will reject her proposal with one number. The tool is Grant Guardian, built with Claude by the Patrick J. McGovern Foundation, and it does not produce a yes-or-no decision or a single composite score. Nick Cain, the foundation's Vice President of Strategy & Innovation, put it this way in the Claude Enterprise case study: "We do not position or expect the tool to be used as the deciding factor." According to Cain, the aim is to standardize how a funder identifies areas that need clarification or deeper conversations with the nonprofit under consideration. Used as the foundation intends, the tool points to questions for her, and people make the funding decision.